When a newly uploaded custom Skill can't be used in claude.ai or Claude Cowork, its security scan may have failed or may still be unfinished, since both states block use. Some failed Skills can be allowed by an organization owner or by a member with a custom role that manages **Libraries**. A caution notice on a working Skill means it passed with a warning. These outcomes come from Skill content scanning, once a Claude Enterprise organization has turned it on.